Kwame, a freelance developer, is staring at his authentication provider's settings screen. One field has a name he doesn't recognize, and he can't find the right documentation page. He also has a second client project starting next week that needs sign-in built from scratch.

His provider is WorkOS, and the `workos` skill in the WorkOS plugin from the Claude marketplace addresses both situations. The skill is meant for use when the user asks for a WorkOS docs URL, term, or dashboard field. Its description gives the Sign-in endpoint and `initiate_login_uri` as examples, so a question about either one falls within its stated purpose.

For the new project, the skill says to start new AuthKit setups with this command:

```
npx workos@latest install
```

The command needs no WorkOS account, so Kwame can begin that setup without registering first.